**Stopping further deployments without breaking the conversation**

An agent ran a slow `deploy` tool earlier in a Claude Messages API conversation, the application answered it with a running result, and the deployment is now over. You don't want Claude to deploy again. Removing `deploy` from `tools` makes the request fail with a 400 error, since async tools require the definition in all later requests, including those after the call's end. Keep sending the definition and withdraw the custom tool through mid-conversation tool changes, a beta feature. The block that does this is `tool_removal`.